An allowance of 1,550 free hours per month, counted per organization, covers Claude running sandboxed code on the Claude API before any charge begins. Hours past the allowance cost $0.05/hour. That rate belongs to the code execution tool, and it has an exception: using the tool together with the web search or web fetch tools makes code execution free.